A conversation carries the same name in the app's sidebar and in the Anthropic Console because its title is set on the server, where the opening message retitles the Claude Managed Agents session. In the assistant-ui quickstart from Anthropic's claude-quickstarts repository, that opening message is also what brings the session into being: assistant-ui responds to it by invoking the thread-list adapter's `initialize()`, which runs `sessions.create()`.